Finding a charge or deposit entered twice during a monthly close takes three matches at once: an amount equal within 0.01 (in the business's currency), an identical vendor or customer name, and posting dates no more than 5 calendar days apart. Two out of three does not raise a flag. The decision on each flagged pair rests with the user, since a recurring weekly subscription can be legitimate while another pair is a true duplicate that should be voided. This rule is Step 4 of month-end-prep, a skill for Claude in Anthropic's Small Business plugin (repository anthropics/knowledge-work-plugins).